Screenwriting software that expands a film treatment into a full-length script keeps producing drafts that stop before the third act. The team submits these drafts to Claude as discounted jobs that finish in the background, and it wants to know how long a single response can be.

Those jobs run on the Message Batches API, which processes Messages API requests asynchronously at 50% of standard prices. When a batch enables the beta `output-300k-2026-03-24`, the cap on `max_tokens`, the output limit of each request, rises to 300,000. The higher cap applies only to supported models, and Claude Opus 5.6 and Claude Sonnet 5.6 are not among them. If the script drafts run on either of those two models, enabling the beta will not give them the 300,000 cap, so the team has to settle the model question before planning around longer scripts.